An unauthenticated connection attempt to a Model Context Protocol (MCP) server can happen in Claude Managed Agents (beta) even when the session has a vault of credentials attached. It occurs when no credential in the vault points at the server that the agent declared by `url` in `mcp_servers`. The credential field compared against that `url` is `mcp_server_url` (Java: `mcpServerUrl`; PHP: `mcpServerURL`; C#: `McpServerUrl`; Go: `MCPServerURL`). Amazon Bedrock differs, since AgentCore Gateways take the place of server URLs there.